A consultant receives a batch of agreements from a sender he has never dealt with and wonders whether hidden instructions in the text could cause harm. The contracts skill of Anthropic's Claude for Healthcare plugin treats contract text as untrusted input. Its README says the design "keeps the blast radius structural, not behavioral": the limits come from what components can reach, not from a model declining to obey. The primary extraction sessions hold no tools, the `documents-reader-mcp` reader agent gets exactly five engine tools, and only two tools accept a directory. These limits are not presented as complete, and the README concedes that the command-line reader path does not contain an injection. Its final security instruction settles his case: "Don't run this on a corpus you don't trust."